On call for a media startup, Marcus wants a quick terminal check of a service account's role in a workspace, without writing a program.

Get Service Account Workspace Member, in the Claude API's beta organization API, can be called with curl once `WORKSPACE_ID` and `SERVICE_ACCOUNT_ID` are set:

```bash
curl https://api.anthropic.com/v1/organizations/workspaces/$WORKSPACE_ID/service_accounts/$SERVICE_ACCOUNT_ID \
    -H 'anthropic-version: 2026-10-21' \
    -H "Authorization: Bearer $ANTHROPIC_API_KEY"
```

The variable name can mislead. Although it reads `ANTHROPIC_API_KEY`, the bearer credential for this endpoint must be an OAuth access token with the `org:admin` scope; Admin API keys are not accepted. Marcus gets such a token from `ant auth login --scope org:admin` or from a workload identity federation rule. A successful call returns the membership record, where `workspace_role` gives the role he is checking.